**Q: Updated my agent with `agents.update()`, but brand-new sessions from my backend still behave the old way. Claude Managed Agents beta. What gives?**

Check whether your backend pins an agent version. In Claude Managed Agents, an update that changes an agent adds a new version under the same ID, and only new sessions that don't pin a version move to it automatically. If your application code names a specific version when it creates sessions, those sessions keep using that old version however many updates follow. Change the pinned version in the code to the new one as part of the same change.